**"It's only caching" is not a reason to skip testing**

A reviewer may wave through a caching, streaming or thinking display change on the Claude API because it is intended to leave the model's capability alone. Intent is not a measurement. Setting up caching, for instance, can mean moving static content ahead of variable content, which changes the prompt. Settings like these, loop and output changes, and tradeoffs all share one requirement, the eval, in which the change is tested on the actual workload.